**Q: When an AI output goes wrong, there's normally one root cause to hunt down, right?**

Often there's more than one. Claude Academy's course "AI capabilities and limitations" teaches that real tasks rarely test one property at a time. Its four properties of generative AI (Next Token Prediction, Knowledge, Working Memory and Steerability) collide in real use. One example is a long contract review, which strains working memory while also reaching past the model's knowledge. Another is a vague creative brief, which tests steerability right where next-token prediction wants to fill in something plausible. The final section, "Putting it all together and next steps", has you diagnose such failures by naming which properties are colliding.